For AI to surface reliable, accurate insights about a company's work, it needs access to context, and Anthropic's customer story on Asana says a particular data model supplies the necessary structure. That model records work-related relationships, context and information spanning a whole organization. Asana calls it the Work Graph, and it is the model into which Asana integrated Claude.